# Troubleshooting: Get Spend Limit returns HTTP 403

**Applies to:** the Get Spend Limit endpoint in the Claude API's beta organization API, `GET /v1/organizations/spend_limits/{spend_limit_id}`, which looks up a single spend limit (a cap on metered spend) by ID.

**Symptom.** A request that should return the spend limit comes back with status 403.

**Reproduce it outside your application.** A plain curl call removes your own client code from the picture and prints the response body. It passes the key as a Bearer token in `Authorization`:

```bash
curl https://api.anthropic.com/v1/organizations/spend_limits/$SPEND_LIMIT_ID \
    -H 'anthropic-version: 2026-10-21' \
    -H "Authorization: Bearer $ANTHROPIC_API_KEY"
```

**Find the code in the body.** Error codes that are specific to this endpoint are reported in the response body at the path `error.details.error_code`. Read that value before drawing conclusions from the status number.

**Interpret what you find.** Get Spend Limit has one endpoint-specific code, `spend_limits_admin_api_writes_not_enabled`, and it arrives with HTTP status 403. The code's name mentions writes, yet this `GET` request is able to return it, so code that only reads spend limits should still be ready to recognize it.

That code does not cover every possible failure. Like any method of the Claude API, Get Spend Limit can also answer with the API's general HTTP errors. If `error.details.error_code` does not contain `spend_limits_admin_api_writes_not_enabled`, do not report the failure under that name; handle it through whatever path your application uses for general API errors, and log the status together with the body.